At a university research lab, each scientist's model requests must carry that person's own project code and access token. The lab's administrator started by making one configuration file per person, each with different values in `inferenceCustomHeaders`, the Claude Desktop on 3P key that adds fixed headers to every model request.

Claude Desktop on 3P, the third-party mode of the desktop app, has a better route. Tokens and header values that differ per user belong in the output of the credential helper, the executable named in `inferenceCredentialHelper`. The script prints JSON with a `headers` field:

```json
{"token": "...", "headers": {"X-Project": "genomics-7"}}
```

If `inferenceCustomHeaders` also defines `X-Project`, the helper script's header takes priority. The administrator can therefore keep shared routing headers in `inferenceCustomHeaders`, which is plain configuration and must hold no credentials, and let the script supply each person's values.